**Checklist before shipping a larger schema for Claude structured outputs**

A conference app extracts session proposals with structured outputs, the stable Claude API feature that makes Claude's response follow a JSON schema sent with the request. The schema began with three fields and will grow each release. It lives in a JSON file and is sent as plain JSON in `output_config.format`:

```json
"output_config": {
  "format": {
    "type": "json_schema",
    "schema": {
      "type": "object",
      "properties": {
        "speaker": {"type": "string"},
        "talk_title": {"type": "string"},
        "needs_projector": {"type": "boolean"}
      },
      "required": ["speaker", "talk_title", "needs_projector"],
      "additionalProperties": false
    }
  }
}
```

Run these checks whenever the file changes.

1. **Every object is closed.** Set `additionalProperties` to `false` on each object, including any newly nested one.
2. **Each JSON Schema feature is supported.** The structured outputs schema rules define which features are accepted. Remove any unsupported feature, because it returns a 400 error.
3. **No foreign keywords remain.** Keywords that aren't part of JSON Schema, such as OpenAPI's `nullable`, must also come out.
4. **Field order has been looked up.** Property order is a topic of the schema rules. If the app depends on `speaker` appearing before `talk_title`, read that rule instead of assuming an order.
5. **The schema stays within limits.** The schema rules set limits on complexity, so compare a large addition against them even when each new keyword is supported.
6. **Someone has read about compilation.** Schema compilation falls under the same rules and belongs in the review of a schema change.
7. **The model is supported.** `claude-opus-5-6`, `claude-sonnet-5-6` and `claude-haiku-5-5` are among the models that support structured outputs.